# The Selection Record in Claude for Manufacturing

Anthropic's claude-for-manufacturing plugin, kept in the GitHub repository anthropics/claude-plugins-official, defines handoff contracts: files that fix the shape of what one skill emits and another consumes. One of them, the supplier-bid contract, covers two records. The first describes each bid that a supplier returns. The second, the selection record, captures what the buyer decided.

The `supplier-quote-request` skill writes the selection record once per decision. The moment comes when the buyer says which bid they chose, and only after the bid comparison was on screen. This timing follows the *Supplier send and selection* gate in the plugin's `approval-gates.md`.

The outcome goes into the required `decision` field, an enum limited to `award`, `split_award`, `no_award` and `rebid`. The skill's own advice is stored next to it. The required list `recommended_bid_refs` holds what the skill recommended, and the required boolean `follows_recommendation` states whether the buyer went along with it. Keeping both means that a decision against the recommendation stays visible. If the skill recommended nothing, `recommended_bid_refs` is empty.

The contract is explicit about the record's limits: "A selection record is not a purchase order and not an award notice." Writing it puts nothing into the ERP (the enterprise resource planning system) and sends nothing to the supplier. The required boolean `po_raised` reflects this. From `supplier-quote-request` it is always `false`, since the purchase order is raised by the buyer in the ERP, either NetSuite or Infor M3. A buyer who wants an award notice for the chosen supplier, or regret notes for the others, gets them as drafts, like every other supplier email.